A DevOps engineer at a biotech startup runs a script that adds a new executive to a leadership group in Claude Enterprise, and the Claude organization API answers with HTTP status 400. The error carries this code:

```
error_code: "rbac_group_grants_owner_access"
```

Its details object is `RBACGroupGrantsOwnerAccessErrorDetails`. The code means that a role attached to an RBAC Group in the request grants owner access. For such a group, the API does not add members, whether directly or through an invite. It also does not remove the group's members or delete the group. Switching the script to send an invite would therefore meet the same limit. The engineer has to make the change in the organization's admin settings in Claude.